Message threads in the Claude Messages API (beta) are short-lived server copies of a conversation, but tracking their expiry takes no timer. Send the continue request, the one with `"type": "continue"` in its `thread` field, whenever the next turn is ready. If the error code `thread_not_found` comes back, replay the conversation by sending all of it in a new create request.